Legal research, summarization, and Q&A over a person's own files, playbooks and skills are grouped under one part of the GC AI plugin for Claude. In each case the user has a legal question and wants it grounded in their GC AI knowledge base. Naming specific documents for the question to run against is optional. The plugin's marketplace listing calls this component ask.